**Why is Guzzle showing up in the install line for the Claude PHP quickstart, and which version of it do I want?**

The PHP quickstart for the Claude API asks Composer for two packages at once: `anthropic-ai/sdk`, which is the Anthropic PHP SDK, and `guzzlehttp/guzzle` with the version constraint `^7`. One command in a new project directory covers both:

```bash
mkdir claude-quickstart && cd claude-quickstart
composer require "anthropic-ai/sdk" "guzzlehttp/guzzle:^7"
```

Only Guzzle carries a constraint in that command, and the SDK is named without one. Put your code in a file called `quickstart.php`, then execute it directly:

```bash
php quickstart.php
```

Authenticate before running it, either by signing in with `ant auth login` or by setting the `ANTHROPIC_API_KEY` environment variable, which the SDK reads automatically.